**I'm filtering Claude Tag events for setup-link approvals and searched for "approved". Nothing. What are they called?**

The approval event uses "enabled" in its name. When a person submits a credential for approval through a setup link in claude.ai, the Activity Feed also records these events:

| Step | Event |
| --- | --- |
| The credential is submitted | `ccr_agent_proxy_provisioning_link_submitted` |
| It's approved | `ccr_agent_proxy_provisioning_link_enabled` |
| It's rejected | `ccr_agent_proxy_provisioning_credential_rejected` |

Watch the prefix when you filter: the rejection event has `provisioning_credential` where the other two have `provisioning_link`. The feed records changes only while the Compliance API is on for your organization. The related Claude Tag API is in beta and limited to Claude Enterprise organizations.